A junior developer at a logistics firm opens an empty C++ file, ready to write the part of a dispatch tool that shows a colleague's shared screen. His first question is what belongs at the very top of the file.

The `ScreenShareManager` example answers this. It is a C++ class for receiving screen shares with the Zoom Video SDK on Windows, found in the partner-built Zoom plugin in Anthropic's knowledge-work-plugins repository. The example includes `windows.h` and three SDK headers: `zoom_video_sdk_api.h`, `zoom_video_sdk_interface.h` and `zoom_video_sdk_delegate_interface.h`. After the includes, and before the class that derives from `IZoomVideoSDKDelegate` is declared, it places the `USING_ZOOM_VIDEO_SDK_NAMESPACE` macro on a line of its own:

```cpp
#include <windows.h>
#include <map>
#include "zoom_video_sdk_api.h"
#include "zoom_video_sdk_interface.h"
#include "zoom_video_sdk_delegate_interface.h"

USING_ZOOM_VIDEO_SDK_NAMESPACE
```